Sitting between a language-learning app and the Claude API is a small Go proxy. It decodes each incoming body into `anthropic.MessageNewParams`, encodes it again and forwards it. A diff of input and output shows missing keys, though neither step returned an error.

Parameter types in the Anthropic Go SDK, those with `Param` in the name such as `MessageNewParams` and `ToolUnionParam`, are designed only for outgoing requests. They marshal correctly, but round-trip deserialization is not fully supported. An unmarshal followed by a marshal can silently lose values, including:

- keys that the struct doesn't define
- unknown variants of most unions (values with several possible forms)
- explicit nulls on fields whose type isn't the optional wrapper `param.Opt[T]`

The proxy avoids the loss by calling `params.UnmarshalJSON(b)` and then `param.SetJSON(b, &params)`, which needs SDK v1.20.0 or later and makes the SDK send the raw JSON.